**Block's Pattern for Connecting an Agent to Internal Tools**

Block, the company behind Square and Cash App, extends its open source AI agent, codename goose, through MCP. In Block's setup, MCP is how goose connects diverse systems, and an MCP server is the piece built for a particular tool. Anthropic's case study shows the pattern in three moves.

**Build a server for the tool.** Block can create an MCP server for any internal tool and attach it to workflows. The operations team uses AI in this way to close case tickets, and other departments use it to reach the data they need.

**Put the system's know-how in the server.** Beacon is an internal Block service. Engineers built a system that teaches Claude to write code for it: an MCP server instructs the large language models on Databricks in how to submit code to Beacon. Machine learning engineers can then produce sophisticated data features even if they lack deep knowledge of Block's backend systems.

**Pick a model that suits the work.** Both examples depend on the capabilities Block particularly valued in Claude, namely tool use and code generation. When the case study was written, Block assigned models by task. Claude 3.7 Sonnet handled requests that needed more steps and planning. Claude 3.5 Sonnet was the choice for complex data analysis that called for sophisticated reasoning.

The result is a single agent, running on Claude in Databricks, that reaches ticketing work, feature engineering and departmental data through servers Block writes itself.